Halfway through a conversation in Claude Desktop on 3P, a copywriter named Sam notices that the chat is being counted against yesterday's client. He wonders whether he has to start over.

He doesn't. The client label is a usage tag (beta), which his administrator defined and allowed on chats and sessions outside projects, something that needs Claude Desktop 19.28495.1 or later. Users fill in the tags of a chat or session in the **+** menu, under **Tags**. To change one later, Sam selects the tag in the title bar. The change applies from his next message, or from a later one if Claude is still working.

His developer colleague has less room to correct a mistake: the tags of a Code session can't be changed after it starts, so she checks them before beginning.